# Briefing: controls for unattended runs in cwc-long-running-agents

**Subject.** The Claude Code config in Anthropic's GitHub repository anthropics/cwc-long-running-agents, and how a person runs, redirects and stops an agent that works across many sessions.

**Driving the sessions.** For unattended multi-session runs, the config's README recommends pairing the config with one of two things. The first is the `ralph-loop` plugin, found in the anthropics/claude-plugins-official repository. The second is a wrapper script that makes the following call in a loop:

```bash
claude -p "continue from PROGRESS.md"
```

**Saving work between sessions.** The hook `.claude/hooks/commit-on-stop.sh` commits at the end of every session. In a looped run, each session therefore closes with a commit.

**Redirecting the agent.** An operator who wants to pass along guidance writes it into `./STEER.md`. The hook `.claude/hooks/steer.sh` surfaces that content to the agent one time and clears it afterward, so a given note is delivered once.

**Stopping the agent.** The hook `.claude/hooks/kill-switch.sh` watches for a file named `./AGENT_STOP`. For as long as that file exists, every tool call is halted.

**How the two file-based controls differ.** Steering depends on what `./STEER.md` contains, and the hook removes that content after a single delivery. The kill switch depends on whether `./AGENT_STOP` is present, and its effect lasts for the whole time that the file is there. An operator who sees a run heading the wrong way can choose between them on that basis: a note in `./STEER.md` to give new direction, or `./AGENT_STOP` to halt all tool calls.